Keeping a small business's books involves categorising bank transactions, issuing invoices, recording customers, storing receipts and documents, logging time and reading reports. One product in the Claude marketplace gathers those jobs together: its bank transactions come with AI categorisation, receipts go to a receipt inbox, documents to a vault, hours to a time tracker, and it supplies financial reports. That product is SuperBooks, made for freelancers and small teams.